The docx skill, defined in `skills/docx/SKILL.md` in Anthropic's anthropics/skills GitHub repository, is the set of instructions Claude loads to create, read, edit and manipulate Word documents (.docx) and Word templates (.dotx). Its description names formatting such as tables of contents, headings, page numbers and letterheads, and it also covers inserting or replacing images, find-and-replace, tracked changes and comments. The same description rules out several uses: "Do NOT use for PDFs, spreadsheets, Google Docs, or general coding tasks unrelated to document generation."